# Design note: endpoint rules affected by Claude Desktop v4.23118.0 and v4.23118.1

This note is for teams that maintain device images, signing rules and certificate stores for Claude Desktop.

**Code signing on macOS.** With v4.23118.1 (2026-11-09), Claude Code was signed with a newer Developer ID certificate from the same Anthropic team, Team ID Q6L2SF6YDW. A rule that matches on the Team ID needs no edit. A rule that pins the certificate itself needs the new certificate added beside the old one.

**Tool locations on Windows.** The same release stopped Claude Code from finding the programs it starts, such as git, through network (UNC) or relative PATH entries or behind a link to a network share. An image that exposes Git only in those ways produces sessions that use PowerShell instead of Git Bash.

**WSL.** For third-party (3P) deployments, v4.23118.0 (2026-11-05) added `disableWslSessions`, an MDM-profile-only key that blocks Code sessions inside WSL. Leaving it out does not open WSL on managed devices; that takes a machine-wide `false`.

**Private CAs.** Also in 3P deployments, Chat and Cowork on macOS and Linux began ignoring cross-certificates between old and renewed private root CAs. If a proxy's or gateway's issuing CA names one by serial number, requests can end in a certificate error. The store should hold both roots and that CA, and Claude must be restarted afterwards.

**Timing.** Version 4.23118.0 made downloaded updates install sooner in 3P deployments on macOS and Windows: Claude restarts by itself after ten minutes with no Claude window in use and no task running. `disableAutoUpdates` halts new downloads only, so an update already on the device still installs.